Anthropic's case study on the accounting firm Armanino lists three headline figures for its use of Claude. Two are estimated audit benefits: a 65% reduction in time spent on manual writing tasks and a 60% decrease in follow-up clarifications needed. The third concerns development speed, with 2 weeks from idea to production for new AI-powered tools. The percentages are presented as estimates.